A developer adopting Claude Opus 5.6 can ask Claude to revise existing prompts, limited to confirmed fixes:

```text
/claude-api update this project’s prompts for claude-opus-5-6. Only fix behavior that I confirm.
```

Starting from nothing works too:

```text
/claude-api build a small app that uses claude-opus-5-6
```

Moving a whole project to `claude-opus-5-6`, or listing what the move would break without edits, goes through the same entry point, the `/claude-api` command.